Schema limits are stricter on Claude 5.5 and earlier models, and that matters for server-side fallback, the Claude API beta that retries refusals on another model. When the requested or a fallback model is later than Claude 5.5, a refusal can stand if the API can't enforce the request's schema on the fallback model, even though the requested model accepted it. Exceeding the fallback model's limits is one cause; a keyword that isn't part of JSON Schema is another. This applies to streaming and non-streaming requests, and the API doesn't reject them up front.